A grant-writing tool for small charities checks on its drafting agent with a timer: every so often the browser asks the server whether anything new has happened. The developer wants updates to arrive as they occur, and wonders whether the timer has to go.

Claude Managed Agents (beta) supports both reading styles for a session's events. ListEvents is the polling route and returns results in pages. StreamEvents opens a server-sent events (SSE) stream, on which the server pushes events to the client.

```
GET /v1/sessions/{session_id}/events          # ListEvents: poll, paginated
GET /v1/sessions/{session_id}/events/stream   # StreamEvents: SSE
```

The timer can keep calling the first path, and the live view can switch to the second. Both need the header `anthropic-beta: managed-agents-2026-04-01`, which the SDKs add automatically. In Python and TypeScript the methods are `client.beta.sessions.events.list` and `client.beta.sessions.events.stream`. Go names the streaming method `Sessions.Events.StreamEvents`, not `Stream`.